**Where should the `age` key files go when backing up self-hosted Claude Managed Agents?**

*For tidiness I was going to put `cma-backup.agekey` and `cma-backup.agepub` in the same folder as my encrypted database dumps. Any objection?*

Yes, for the private key. Those two files are the key pair that the `age` encryption tool uses for self-hosted Claude Managed Agents database backups, and they belong in different places.

`cma-backup.agekey` is the private key. Store it separately from the backups, and don't lose it: without that file, no backup encrypted with the pair can be restored.

`cma-backup.agepub` is the public key. Leave it in the directory where you run the backup, because the command reads it from there on both Kubernetes and Docker Compose:

```bash
age -r "$(cat cma-backup.agepub)" -o cma_server-<old-version>.dump.age
```

That line is the encrypting half of the backup pipeline, fed by `pg_dump`.